When annotating Agent Skills results from the beta namespace of a Claude SDK that has stopped sending `skills-2025-10-02` (TypeScript SDK 0.122.0 onward, for instance), use the beta type names, even though the shapes equal the non-beta ones. A Skill returned by `client.beta.skills` is a `BetaSkill`, and a deleted one is a `BetaDeletedSkill`. Versions are typed `BetaSkillVersion` and deleted versions `BetaDeletedSkillVersion`, except in PHP, where those two are `SkillVersion` and `DeletedSkillVersion`.